# Decision guide: org-wide or per-user values in the Claude Office add-in

Step 3 of the `/claude-for-msft-365-install:setup` wizard decides where each connection value for the Claude Office add-in lives. The add-in looks at a user's extension attributes first and falls back to the parameters in its manifest, the XML file deployed to the organization.

**First, does anything vary per user?** The wizard tells Claude to ask the admin concrete questions for their path:

- Gateway: one URL for everyone? One token, or a token per user?
- Vertex: the same project and region for all, or do some users need a different region for data residency?
- Bedrock: one role, or team-specific roles?

If nothing varies, every value goes in the manifest and per-user config is skipped. Otherwise the unique key goes to per-user config and the remainder to the manifest.

**Second, what is being carried?** On Anthropic's Entra app, the default when `graph_client_id` is unset, extension attributes hold only eight connection keys: gateway URL and token, Bedrock role and region, GCP project and region, and Google OAuth client ID and secret.

- One of those eight: use extension attributes. They are written with an `az rest PATCH` per user, take less work, and are always flat strings of at most 256 characters.
- `mcp_servers`, `skills`, any other provider, telemetry or policy key, or anything structured: use a bootstrap endpoint. This is an HTTPS service the organization builds, which is more work but has no shape limits.

**Third, is consent needed?** Either per-user mechanism needs `entra_sso=1`, and Azure admin consent (Step 2, following `commands/consent.md`) is required only when that setting is on. Bedrock needs it too, since the Entra token is its STS web identity.